`format_number(val, format_type='number')` is a helper in the data-visualization skill of Anthropic's Data Analyst plugin that formats numbers for chart labels. Values whose absolute size reaches 1e9, 1e6 or 1e3 are shortened to one decimal with B, M or K; smaller ones print as whole numbers. Type `'currency'` prefixes `$`, type `'percent'` appends `%` after one decimal, and any other type falls back to `str(val)`.

```python
def format_number(val, format_type='number'):
    """Format numbers for chart labels."""
    if format_type == 'currency':
        if abs(val) >= 1e9:
            return f'${val/1e9:.1f}B'
        elif abs(val) >= 1e6:
            return f'${val/1e6:.1f}M'
        elif abs(val) >= 1e3:
            return f'${val/1e3:.1f}K'
        else:
            return f'${val:,.0f}'
    elif format_type == 'percent':
        return f'{val:.1f}%'
    elif format_type == 'number':
        if abs(val) >= 1e9:
            return f'{val/1e9:.1f}B'
        elif abs(val) >= 1e6:
            return f'{val/1e6:.1f}M'
        elif abs(val) >= 1e3:
            return f'{val/1e3:.1f}K'
        else:
            return f'{val:,.0f}'
    return str(val)
```